Where should a "work exhaustively from now on" instruction go? A developer of a warehouse inventory chat has been inserting it ahead of the user's newest question. On the Claude API, a mid-conversation system message is a `{"role": "system", ...}` entry inside `messages`, and the placement rule is that it follows a user turn. Anthropic's orchestration mode example (Python, model `claude-opus-5-6`) therefore appends the user's message first and any due system messages second.

```python
messages.append({"role": "user", "content": "Reconcile March's stock counts."})
messages.append({"role": "system", "content": MODE_ENTER})
```

`MODE_ENTER` is the text announcing that the mode, which delegates substantive tasks to parallel subagents by default, is active. This order satisfies the rule, and it leaves every cached byte ahead of the notice untouched. Mid-conversation system messages work only on the models and platforms that support them, so the developer should confirm support for the chosen model first.